Look at what is left behind to tell apart two Claude API features for long conversations. If earlier material has been boiled down into a summary, the feature at work is compaction (`compact_20260112`, beta `compact-2026-01-12`). If old tool results or thinking blocks have been cut with nothing substituted for them, that is pruning, and the feature responsible is context editing (beta `context-management-2025-06-27`).